Requests sent while an offer is still awaiting acceptance never receive its discount, and accepting later doesn't reach back to cover them. Holders of an Amazon Bedrock private offer can get the discount from request one by speaking with their Anthropic or AWS account representative ahead of sign-up. For a migration from an existing Anthropic organization that includes an offer, the sequence is sign-up first and acceptance second. Both instructions come from the no-retroactive-discount rule for private offers on Claude Platform on AWS.